All outbound traffic at Hannah's game studio passes through a gateway she maintains, and she suspects it is dropping something from Claude's requests. The studio runs cloud sessions on its own runners through a Claude Code self-hosted environment, in public beta on Team and Enterprise plans.

After a test session in auto mode, she searches the runner's log for `auto mode server check` and finds a line ending `off reason=network_or_provider`. At least one model request went without the server-side classifier review. The fix is to have the proxy or gateway pass both the review request and its results through.

A colleague at another site sees the same reason with no proxy or gateway in the path. He should report an issue to confirm whether his provider and region have the review. This check requires Claude Code v2.1.341 or later on the runner and in the session.